**Questions from Team and Enterprise users of Claude in Chrome**

*Why can't I install the extension?*
On Team and Enterprise plans, your admin decides whether Claude in Chrome, Anthropic's browser extension, is enabled for the organization. Contact that admin if you can't install or use it.

*Why can't Claude work on a certain website?*
One possible cause is an admin setting. Admins can restrict the websites Claude may access through allowlists and blocklists.

*Can I record a workflow?*
Recording is limited to the classic side panel, which some Enterprise organizations still have. If your panel runs as a Claude Cowork session, there is no way back to classic. Team users, like those on Pro, Max, and Ultra, can record a skill in Claude for Mac instead.

*I have the classic panel. What are the steps?*
Click the record icon in the extension panel, carry out the steps yourself, stop the recording, and save the result as a shortcut. Claude learns to repeat the steps, which is useful for browser chores that follow one pattern each time.

*How do shortcuts work?*
They are reusable instructions that function only in the classic side panel on Team and Enterprise plans. Save a good prompt as a shortcut, type "/" in the chat, and pick it from the list. The extension settings are where you edit or delete them. Pro and Max users can still see and copy saved shortcuts in those settings, but the shortcuts no longer run.

*Will my scheduled shortcuts stop?*
No. On Team and Enterprise plans, those already scheduled in the extension keep running, and the classic side panel can schedule more.